Three symptoms hit a hotel-housekeeping scheduler in one afternoon: staff messages to the agent bounce with a 400, a reply to one of the agent's calls bounces too, and the event feed shows a vague model failure.

One cause can explain all three in a Claude Managed Agents session with async tools (beta, header `managed-agents-2026-04-01`): the workspace doesn't allow the session's inference geography. In that state, a `user.message` event gets a 400, and an answer to a call might get the same error. The session's stream can also show `model_request_failed_error`, whose message doesn't name the geography, so the text gives no direct hint.

The agent can still be interrupted in the meantime. To recover, allow the geography again in the workspace. After the stream error, also send a message once the geography is allowed.